`trade-study-report`, part of the Claude for Manufacturing plugin, still works when only the trade study matrix exists, meaning the criteria, weights, options and scores, and no analysis results have arrived yet. In that case it produces the scored comparison anyway but clearly marks it as judgment-based, not analysis-based. Every score reads as judgment throughout and is never presented as the product of analysis.